Nobody on a translation agency's engineering team recognizes one of the certificate authorities (CAs) listed for its Claude Enterprise connection to a glossary MCP server. Someone proposes removing it and moving on.

An unaccounted-for CA under **Certificates** on an MCP tunnel's page in claude.ai is handled in two stages. First, the team works with an Owner through the procedure called "Revoke an unused certificate". It begins by ruling out an innocent explanation: an old CA that one of the tunnel's installs still serves.

If that check leaves the CA unexplained, the team also follows the procedure for responding to a compromised MCP tunnel. This second stage applies even when the Owner has already revoked the CA. An unknown entry matters because anyone holding a setup token can add a CA until the token is revoked or expires.